**Q: Claude models resist prompt injection, so I can skip the extra security layers around my Agent SDK deployment, right?**

No, keep the layers. The threat model for Claude Code and Agent SDK deployments has two causes of unintended actions. One is prompt injection, meaning instructions embedded in content that the agent processes. The other is model error. Claude models are designed to resist this, and you can find evaluation details in the model overview and in the system card for the specific model you deploy. Even so, defense in depth, which means layering multiple controls, is still good practice. Plan for both causes, because an agent can take an unintended action through model error even when nobody has planted instructions.